**Minimal agent loop in Python**

A minimal agent loop with the Anthropic Python SDK creates a client, calls `claude-sonnet-5` inside `while True:`, and branches three ways on the stop reason. It prints the text and breaks on `end_turn`, runs tools and extends the conversation on `tool_use`, and prints the stop reason and breaks on anything else. The names `tools` (tool definitions), `messages` (the conversation) and `run_tool` (your tool executor) are defined beforehand.

```python
import anthropic

client = anthropic.Anthropic()

while True:
    response = client.messages.create(
        model="claude-sonnet-5",
        max_tokens=1024,
        tools=tools,
        messages=messages,
    )

    if response.stop_reason == "end_turn":
        for block in response.content:
            if block.type == "text":
                print(block.text)
        break

    elif response.stop_reason == "tool_use":
        tool_results = []
        for block in response.content:
            if block.type == "tool_use":
                result = run_tool(block.name, block.input)
                tool_results.append(
                    {
                        "type": "tool_result",
                        "tool_use_id": block.id,
                        "content": result,
                    }
                )
        messages.append({"role": "assistant", "content": response.content})
        messages.append({"role": "user", "content": tool_results})

    else:
        print(f"Stopped early: {response.stop_reason}")
        break
```